`authorization: Bearer` is the header form that presents the access token on cURL requests for customer-owned storage on Google Cloud Storage, part of Enterprise Frontier Safeguards (beta). The token has the `org:admin` scope and is read from a shell variable:

```
authorization: Bearer $ANTHROPIC_AUTH_TOKEN
```

The account behind the token must have the admin role. Because the token is short-lived, a 401 error from the Claude Platform Admin API means you should get a new one and update the variable.